Three pieces of information let a CI job use workload identity federation against Anthropic's Admin API: which `org:admin` rule applies (an ID like `fdrl_...`), which organization is meant (its UUID), and the job's identity JWT. A fourth, the rule's target service account (`svac_...`), can be left out; when supplied, it goes in `ANTHROPIC_SERVICE_ACCOUNT_ID`. A setup without it, for the SDKs or the `ant` CLI, reads:

```bash
export ANTHROPIC_FEDERATION_RULE_ID=fdrl_...
export ANTHROPIC_ORGANIZATION_ID=<org-uuid>
export ANTHROPIC_IDENTITY_TOKEN_FILE=/path/to/jwt
```

`ANTHROPIC_IDENTITY_TOKEN` is the alternative to the file-path variable.